Responding to a data subject access request (DSAR) in Claude for Legal means verifying, locating, assessing and drafting a reply, and the command that walks through this is `/privacy-legal:dsar-response`. Reviewing a data processing agreement (DPA), with controller versus processor detected automatically, is handled by `/privacy-legal:dpa-review`. The two commands come from Anthropic's privacy-legal plugin, and a lawyer reviews and verifies their drafts before relying on them.